Picking up a conversation with Claude where it was left off, even after switching devices, depends on chat history staying in sync with web chats. Anthropic announced an app with that syncing on May 1, 2024 and said it gives users the same experience they get on mobile web. That app, free to download for all Claude users, is the Claude iOS app.